**Skill character budget in Claude Code**

The skill character budget in Claude Code governs how much skill description text fits before truncation. Claude Code 2.1.32, released February 5, 2026, changed this budget to scale with the context window, setting it at 2% of context. As a result, users with larger context windows could see more skill descriptions without them being truncated.